**`claude_project_tag_key_created`**

`claude_project_tag_key_created` is an activity type in Anthropic's Compliance API, returned by `GET /v1/compliance/activities`. It records that a tag key for Claude projects, such as a cost code, was created. The new key is identified by `claude_project_tag_key_id`, a string holding its tagged ID. Like neighboring activity types, it also has an `actor` and an optional `created_at`. A fragment, with the ID shortened:

```json
{
  "type": "claude_project_tag_key_created",
  "claude_project_tag_key_id": "tkey_01Ab..."
}
```